**Briefing: what Scan Triage does in the NightVision plugin**

*Context.* The NightVision plugin in the Claude plugin marketplace lets developers configure scans, triage findings, discover APIs and set up CI/CD integrations through natural language, inside their development workflow. Behind it is NightVision, which its listing calls a white-box-assisted DAST (Dynamic Application Security Testing) and API Discovery platform for finding exploitable vulnerabilities in web applications and REST APIs. Scan Triage is the plugin skill that handles scan results.

*Inputs.* The skill interprets results from two scanning engines, ZAP and Nuclei. Those results can be in either of two formats, SARIF or CSV.

*Locating the problem.* To connect a finding with the code behind it, Scan Triage relies on Code Traceback annotations, which it uses to pinpoint the vulnerable code.

*Checking the finding.* For validation, the skill constructs curl commands.

*Fixing the issue.* Scan Triage also suggests remediations. SQL injection, XSS and SSRF are named as examples of the issues it covers, and the list is open-ended, since the listing adds "and more".

*Invocation.* A developer can start the skill directly with its slash command:

```
/scan-triage
```